**How do I tell whether my Claude Platform organization has Legacy ZDR?**

*We're about to split end-customer traffic across workspaces, and Legacy ZDR is listed as a prerequisite. Nobody on my team remembers whether we have it. Where do I look?*

Open the Data retention page in the Claude Console, at platform.claude.com/data-controls/retention, and look at the setting of a new workspace. That setting tells you whether your organization has Legacy ZDR (zero data retention). An organization without it has standard data retention on its workspaces. Legacy ZDR is something you need if you plan to separate eligible end customers' traffic from other traffic by workspace, so check this early. If it turns out to be missing, raise it with your Anthropic account team.